**A sample of routine requests can mislead**

Pulling only everyday requests for a Claude API effort test tends to make all levels look alike, because simple tasks move the least as `output_config.effort` changes. The team might then lower effort without having tested the demanding work where the higher setting pays off. Asking the workload's owner for an example they know to be tough closes that gap. That example is the hard case that the sweep's sample should include.